**Booking flow with a confirmation between steps**

*Our assistant makes a small lookup, asks the user to confirm, then makes another. Worth moving to tool calls from code?*

Likely not. Programmatic tool calling on the Claude API, where Claude's script calls tools from the code execution container (`code_execution_20260120` or later), is a weak fit in three situations, and yours matches at least two:

- **Tools that need immediate user feedback between calls**, like your confirmation step.
- **A few calls with small responses**, especially on a conversation's first turn, where container and script overhead can exceed the savings.
- **Strictly sequential workflows** in which each call depends on Claude reasoning over the previous result, because the script can't skip the model round trip.

Regular direct tool calls suit this flow better.